Lena maintains a museum's guided-tour app on the Zoom Video SDK for Windows. It streams narration in the background, and she wants sending to begin and end cleanly.

The `VirtualMic` class in the Zoom plugin's Send Raw Audio example, from Anthropic's knowledge-work-plugins repository, handles this in two callbacks. `onMicStartSend` opens the PCM file with `std::ios::binary` if a file was set, sets `m_sending`, a `std::atomic<bool>` flag, and starts a `std::thread` that runs the send loop:

```cpp
m_sending = true;
m_sendThread = std::thread(&VirtualMic::SendLoop, this);
```

`onMicStopSend` clears the flag, joins the thread, and then closes the file if it is open:

```cpp
m_sending = false;
if (m_sendThread.joinable()) {
    m_sendThread.join();
}
```

The destructor runs the same clear-and-join code, so the thread is also joined when Lena's object is destroyed.